An entrepreneur named Priya is thinking about buying a travel website and wants an outside estimate of how many visitors it draws, where they live and which pages bring them in. The Ubersuggest plugin for Claude offers domain analysis for questions like these. Its marketplace listing says this feature provides traffic estimates, domain authority, ranking keywords (both organic and paid), top pages, top countries and estimated traffic value. Among the plugin's tools are `domain_overview`, `domain_keywords`, `domain_top_pages` and `domain_top_countries`. With her Ubersuggest account connected, Priya can name the site's domain and ask Claude in plain language for its top pages or top countries. She should keep in mind that the listing calls the traffic and traffic value figures estimates, and that access follows her Ubersuggest plan limits.